Two engineers on a publishing team are arguing over a spreadsheet. Their test of a Claude prompt that tags manuscripts came back with a poor score, and one says the model is too weak while the other says the instructions are sloppy. The number can't settle the argument. A low score on an eval, a set of test cases each paired with an expected answer, says the model got too many cases wrong, but not whether the model or the prompt is to blame. Claude Academy's Introduction to Evals course points out that a score counts failures without explaining them. The pair should open the failed cases and read what came back beside what was expected, because seeing what went wrong and why is how they learn which of the two is at fault.